**Q: Full tool definitions in mid-conversation system messages on the Claude API: still beta, needs a header. Right?**

Right, as of Anthropic's announcement on September 22, 2026. The feature is in beta on the Claude API, and the header to send is `inline-tools-2026-09-15`. With it, a system message inserted partway through a conversation can hold a `tool_addition` block containing a tool's complete definition. That is how you add a tool, change its schema, or move a server tool to a newer version without invalidating the prompt cache. Note that the date in the header name, 2026-09-15, differs from the September 22 announcement date, so copy the header exactly.